An agency CIO tells his tenant administrator that one setting must be identical for all twelve bureaus and for every team within them. The administrator sketches a plan to visit each organization and each directory group and enter the value by hand.

A single lock on the tenant Config page in Claude for Government does the job. A lock prevents levels below from changing a setting, and how far it reaches depends on where it is set. Set at the tenant, it reaches everyone in the tenant. The setting becomes read-only for every organization and at both group levels, namely tenant-wide group settings and organization group settings.

The administrator opens **Settings > Config** at the tenant level, expands the setting, chooses **Must use this value**, and saves. Values that bureaus had set earlier are ignored while the lock stands.